**Q: How is the job post laid out in the job-post-builder worked example, and how long is it meant to be?**

The worked example for this skill in Anthropic's Small Business plugin follows the file `job-post-structure.md` and targets 500–650 words across seven sections:

1. An opening hook explaining why the role exists now.
2. About the company, in 3–4 sentences.
3. About the role, describing what success looks like 12 months in.
4. What you'll do, in 5–6 bullets led by action verbs.
5. What we're looking for, separating required from preferred qualifications.
6. Compensation.
7. How to apply, in one sentence.

For its made-up Senior Product Manager hire, the compensation section lists USD 160,000–USD 185,000 base salary.